**Q: Am I right that Eve Legal doesn't depend on a single provider to reach Claude?**

That's right. Eve Legal, an AI-native platform for plaintiff-side law firms, built the infrastructure around its models itself, in the form of one custom harness. According to Anthropic's case study on Eve, that harness reaches Claude through three routes: the native Claude Platform, Amazon Bedrock, and Google Cloud. It switches between the three automatically, and the stated purpose of the switching is to keep workflows running as the company grows.